A data analyst named Hannah arranged for Claude to tidy her report folder every night at two. Each morning the folder looks untouched. She shuts her laptop down before leaving the office.

Hannah set up a local scheduled task in Claude Code Desktop. A local task runs on her own machine with direct access to her files and tools. It needs no open session and persists across restarts, but it only fires while the app is open and the computer is awake. At two in the morning neither condition holds.

She can move the schedule to working hours and keep the app running. The other kind, a Claude Code cloud scheduled task, runs even when the computer is off and can also start on API calls or GitHub events. It has no access to local files, though, so for a folder on her laptop the local task is the fit.